Invoices for Claude Pro, Max, and Ultra plans bought on the web take their name and address from the payment method as it stood when each invoice was issued. A subscriber who would rather see a company name there can change this for future invoices, though not for ones already issued. To do so, add or update the payment method in Settings > Billing and check the option "Use a different name on invoices."